Does a signed contract with the cloud provider open the door for health data? In this case it does not. An organization can hold a Business Associate Agreement (BAA) with its cloud provider and still be told not to send traffic containing protected health information (PHI) through this feature. The prohibition belongs to Enterprise Frontier Safeguards (EFS) on Amazon Bedrock, a beta that customers access and set up through AWS.